To pin one Bedrock client to a chosen region regardless of what the host machine has configured, a developer on the `anthropic` Python SDK 1.x needs the source that is consulted first. Regions from the boto3 session or `aws_profile` come last, and the variables `AWS_REGION` / `AWS_DEFAULT_REGION` sit in the middle, so either can be overridden. The setting that beats both is `aws_region=`, passed when constructing `AsyncAnthropicBedrock` or `AnthropicBedrock`.

```python
client = AsyncAnthropicBedrock(aws_region=chosen_region)
```